A subagent that hits an obstacle in a Claude Managed Agents (beta) session can't ask for a consultation, since that ability belongs to the primary thread alone. The consulted model also sits outside the set of subagents: it never shows up in `list_agents` results, and follow-up messages through `send_to_agent` don't get to it. This model is the session's advisor, which is unavailable on Amazon Bedrock.